"A workspace without EFS" appears in Claude Platform instructions for Enterprise Frontier Safeguards (EFS). For a platform that serves Claude to its end customers through Amazon Bedrock, the equivalent is sending requests without a project. The platform leaves out the Bedrock project ID and passes only the end customer's user profile ID, the value that identifies the customer to Anthropic.